**Q: I'm new to equity research and trying to picture the industry pages of a first-coverage report. What visuals does Anthropic's template expect there?**

Anthropic's anthropics/financial-services repository includes an initiating-coverage skill, and its report template gives Industry Overview pages 25-30 and six charts. Market size evolution comes first, as an area chart with the CAGR (compound annual growth rate). A competitive landscape map follows in a 2×2 layout. Market share gets two views: a pie chart, and a line chart showing its evolution over time. The last two items are TAM (total addressable market) segmentation and industry trend charts. For those final two, the template names the subject but specifies no chart type.